**My research agent has no idea how many tokens it has left, so it's still exploring when I want it wrapping up. Is there a Claude API feature for that?**

Look at task budgets, which launched in beta on Claude Opus 4.7 on April 16, 2026. You give Claude a token budget for the full agentic loop: thinking, tool calls, tool results, and output all count toward it. Claude Opus 4.7 sees a running countdown and uses it to prioritize work and finish gracefully as the budget is consumed. The budget is advisory, so treat it as guidance for the model. The launch required the `task-budgets-2026-03-13` beta header in your requests.